**Q: In a big repo, I can put instructions in a CLAUDE.md inside a folder or in `.claude/rules/`. Aren't those basically the same thing?**

They overlap in purpose. Claude Code offers two ways to aim instructions at one part of a repository: a per-directory `CLAUDE.md` file, and a path-scoped rule stored under `.claude/rules/`. Either one lets you write conventions for, say, your API package without handing them to Claude for every task.

What separates them is where the file sits and when it loads. A per-directory `CLAUDE.md` sits beside the code it describes and loads at launch if you start Claude in that directory, or on demand otherwise. A path-scoped rule sits in the central `.claude/` folder at the repository root and loads on demand, for example when Claude reads, writes, or edits a file matching its `paths:` glob.